**The gap between sending `iss` and updating server metadata**

Authorization servers frequently start including the issuer parameter, `iss`, before they update their metadata to say so. A Model Context Protocol (MCP) client that discarded responses during that period would break valid logins and gain no protection. Checking the value is safe because the client's expected issuer was taken from metadata it had validated under RFC 8414 §3.3; the only extra responses accepted are those whose `iss` matches that trusted baseline. This reasoning is why SEP-2468 (2026-03-25) chose comparison over discarding.